A floor map that looks live but is a day old would mislead its readers, so this one states its age: "State as of the last export, [timestamp]. Not live." The freshness banner stays above the map. If an export has not arrived, the banner's top row reports it, and the previous day's figures are not carried over; machines read "no data". These freshness rules apply to the floor schematic drawn by the `daily-production-report` skill in Claude for Manufacturing.